**Q: I'm new to our company's Claude Team account and saw a mention of a "limit reset." What does that actually do?**

A limit reset refills your usage. On the Claude Team plan, members work under a five-hour session limit and under weekly usage limits. If you have a limit reset, you can use it to bring either your five-hour session limit or your weekly usage limits back to full. The option only applies when you actually have a limit reset available. It is separate from the regular weekly reset, which happens at a fixed time assigned to your account and is shown in Settings > Usage.